**Q: What goes where in the agent update call for Claude Managed Agents in Java? ID in the builder, or separate?**

Separate. The agent ID is the first argument to `client.beta().agents().update`, and the second is an `AgentUpdateParams` object holding the agent's current version plus whichever fields you are changing. Import that class from `com.anthropic.models.beta.agents`. Here `agent` is the object you got back earlier from `client.beta().agents().create`:

```java
import com.anthropic.models.beta.agents.AgentUpdateParams;

var updatedAgent = client.beta().agents().update(agent.id(), AgentUpdateParams.builder()
    .version(agent.version())
    .system("You are a helpful coding agent. Always write tests.")
    .build());
```

Note that `.version(...)` takes the version the agent has now. Managed Agents is a beta API, and agents are immutable per version, so this change to the system prompt yields a new version.